**Q: I'm new to the AI Governance plugin in Anthropic's claude-for-legal repository. When it runs an AI impact assessment, what does it want to know about human control over the system?**

A: During intake, the plugin's `aia-generation` skill has Claude ask four questions about decisions and oversight. First, does the AI's output trigger an action automatically, or does a human decide what to do with it? Second, if there is human review, how often does the reviewer actually change the output? Third, do people affected by the outputs have an appeals or correction process? Fourth, who is accountable for the system's outputs, and is there a named owner? The intake is meant to be a conversation rather than a form, and Claude gathers these answers before writing any of the assessment.